Java code selects Claude Platform on AWS through a builder setting, with the `.backend(...)` step deciding where requests go. The full expression is `AnthropicOkHttpClient.builder().backend(AwsBackend.fromEnv()).build()`, and it relies on `import com.anthropic.aws.backends.AwsBackend;`. For that setup, keep `anthropic-java` in the build and add one more dependency carrying an identical version number: `com.anthropic:anthropic-java-aws`.